Tomasz wrote a proposed change to the Model Context Protocol (MCP) and keeps refreshing his inbox, unsure when he will learn whether it is being discussed or when feedback will arrive. He considered taking the week before the meeting off.

MCP's formal review of SEPs (the proposals that Core Maintainers decide on) has a fixed run-up. Two weeks before the Core Maintainer meeting, release managers pick the ready proposals together with the Core Maintainers and publish the agenda with links to each proposal. They invite the authors, along with the proposal's working group lead or sponsoring Core Maintainer.

The final week before the meeting is the busy one for Tomasz. Reviewers leave comments on the SEP pull request during those days, and authors and sponsors are expected to respond and to identify which questions need discussion at the meeting.